A poker-strategy tutor assembles its backup models at deploy time, and the developer wants a pre-flight check so that a bad list never reaches players.

The list is the `fallbacks` field of server-side fallback, a beta (header `server-side-fallback-2026-07-01`) on the Claude API and on Claude Models on Google Cloud (Anthropic managed). The check should enforce these rules, since breaking any one returns a 400 `invalid_request_error`:

- The list holds no more than three entries.
- No two entries resolve to the same model.
- No entry names the requested model itself.
- Every entry names a model that the caller can access.
- Every entry is a permitted fallback for the requested model.

The permitted set is in `allowed_fallback_models`, which the developer reads by retrieving the model with the beta:

```text
GET /v1/models/{model}
```